A quality associate at a small biotech company is designing a write-up form for the times when something unexpected in a trial puts people at more risk than anyone knew. He wants to know which fields it needs. The clinical-trial-protocol skill in Anthropic's anthropics/healthcare repository calls such an event an unanticipated problem (UP) and specifies five documentation items in protocol Section 8.4:

- a description of the unanticipated problem
- an analysis of how it meets the UP criteria
- actions taken to prevent recurrence
- the impact on the research and on participants
- protocol amendments or corrective actions implemented

The analysis item refers to three criteria, all of which must hold: the event is unexpected, it is related or possibly related to participation in the research, and it suggests greater risk of harm than previously known or recognized. His form gets one field per item.